**Q: When the `/feature-dev` reviewers find problems, Claude fixes them all automatically, right?**

Not automatically; the decision is yours. In Phase 6 (Quality Review) of Anthropic's Feature Development Plugin, the findings from the `code-reviewer` agents are consolidated and the highest-severity issues are identified. The workflow then presents them and asks what you want to do, with three choices: fix now, fix later, or proceed as-is. Issues are addressed according to your answer.

In the README's OAuth example, high priority issues such as "Missing error handling in OAuth callback (src/auth/oauth.ts:67)" are listed first, medium priority items follow, and the report ends with "What would you like to do?"